**Why a second run of skill-creation code can conflict**

Running a notebook that uploads custom skills for Claude a second time can collide with the results of the first run. Skills created in the earlier session may still be there, and the code tries to create new ones under the same names. The rule behind the conflict, stated in the Claude Cookbook's October 15, 2025 custom Skills tutorial, is that no two skills may share a display title. In the Anthropic Python SDK that title is the `display_name` argument of `client.skills.create`.